Before ordering nodes, a capacity planner at a logistics company needs to know how much CPU, memory and disk each agent session will use on the company's cluster.

The `cma-sandboxes` Helm chart installs self-hosted sandboxes for Claude Managed Agents on Kubernetes, one gVisor pod per session, so the per-sandbox defaults are the figures to plan with:

| Resource | Default | Setting |
|---|---|---|
| Volume at `/workspace` | 10 GiB, `ReadWriteOnce` | `sandbox.workspace.size` |
| Scratch space at `/tmp` | 2 GiB | |
| `/mnt/memory`, for the session's memory stores | 2 GiB | |
| Requests | 0.5 CPU and 1 GiB | `sandbox.resources` |
| Limits | 2 CPU and 4 GiB | `sandbox.resources` |

If the company's agents clone repositories larger than the workspace volume, the planner raises `sandbox.workspace.size` in the chart's YAML settings file. Builds that need more than 2 CPU or 4 GiB call for a change to `sandbox.resources`.